**Q: Zoom RTMS handshake message numbers?**

There are two request and response pairs in the `RTMS_MESSAGE_TYPE` enum, one for signaling and one for media. The RTMS reference in the partner-built Zoom plugin for Claude lists them this way:

| Value | Name | Direction | Purpose |
|---|---|---|---|
| 1 | `SIGNALING_HAND_SHAKE_REQ` | Client to server | Signaling request |
| 2 | `SIGNALING_HAND_SHAKE_RESP` | Server to client | Signaling response |
| 3 | `DATA_HAND_SHAKE_REQ` | Client to server | Media request |
| 4 | `DATA_HAND_SHAKE_RESP` | Server to client | Media response |

The client sends the request in both pairs. The media pair has `DATA` in its names rather than `MEDIA`. Value 0 is `UNDEFINED`, the default, and has no direction.